**What type is the `input` that my hook receives? There seem to be dozens.**

I'm experienced with TypeScript but new to the Agent SDK, and I'd like to understand the structure before I write anything.

The parameter's type is `HookInput`, a union of all the hook input types in the TypeScript Agent SDK. There is one member per hook event, and the naming is regular: take the event name and append `HookInput`. `PreToolUse` gives `PreToolUseHookInput`, `PostToolUse` gives `PostToolUseHookInput`, and `SessionStart` gives `SessionStartHookInput`.

All members extend `BaseHookInput`, so they share fields such as `session_id`, `transcript_path` and `cwd`. Event-specific fields come on top; `PreToolUseHookInput`, for instance, adds `hook_event_name: "PreToolUse"` and `tool_name`, among others.